Suppose a company on Claude Platform wants one application's traffic covered by EFS and another's left out. The two applications need separate workspaces, and the covered one can't be the Default Workspace, which is unable to use the feature. This follows from how Enterprise Frontier Safeguards (EFS, in beta) is scoped: it is switched on workspace by workspace and takes in all requests to all models there.